**Sampling ranges on Claude Opus 4.6, Sonnet 4.6, Opus 4.5 and Haiku 4.5**

`temperature`, `top_p` and `top_k` have ranges that depend on thinking for Claude Opus 4.6, Claude Sonnet 4.6, Claude Opus 4.5 and Claude Haiku 4.5 in Claude API version `2023-06-01`. With thinking, `temperature` must be 1, `top_p` must fall within 0.95–1, and `top_k` isn't accepted. Without thinking, `temperature` and `top_p` each take 0–1, and `top_k` takes 0 or more. Values outside these ranges return a 400 error. A valid pairing with thinking on:

```json
{
  "model": "claude-sonnet-4-6",
  "thinking": {"type": "adaptive"},
  "top_p": 0.95
}
```